# Scheduled runs that pause their own task

A scheduled run in Claude Desktop on third-party (3P) can pause its own task with no approval prompt in two situations. In the Claude tab it takes version 20.12914.0 or later, **Auto** mode, macOS or Linux, and the safety classifier's consent. In the Code tab, an unattended run of a recurring task can do it in any permission mode from version 19.28495.1. The user is then notified and the task's page shows **Paused** with **By Claude**. What still constrains the Code tab case is a deny or ask rule for `mcp__scheduled-tasks__update_scheduled_task`.